# Code review: an external key lookup for Claude Platform on AWS

A teammate's script should print the AWS KMS key behind one external key config, the Claude API's record of a CMEK (customer-managed encryption key) setup. The team accesses Claude through Claude Platform on AWS. The submitted request:

```bash
curl https://api.anthropic.com/v1/organizations/external_keys/$EXTERNAL_KEY_ID \
    -H 'anthropic-version: 2026-10-21' \
    -H "Authorization: Bearer $ANTHROPIC_API_KEY"
```

**The endpoint is right.** `GET /v1/organizations/external_keys/{external_key_id}`, a beta organization endpoint, returns one config from the caller's organization, selected by ID.

**The host and authentication are for a different platform.** This form is the direct Claude API call. On Claude Platform on AWS the host is `aws-external-anthropic.$AWS_REGION.api.aws`, and the request is signed with SigV4 from AWS credentials in place of the Bearer API key.

**Two headers are missing from the AWS form.** It carries `x-amz-security-token` for the session token and `anthropic-workspace-id` for the workspace.

Suggested replacement:

```bash
curl https://aws-external-anthropic.$AWS_REGION.api.aws/v1/organizations/external_keys/$EXTERNAL_KEY_ID \
    -H 'anthropic-version: 2026-10-21' \
    --aws-sigv4 "aws:amz:$AWS_REGION:aws-external-anthropic" \
    --user "$AWS_ACCESS_KEY_ID:$AWS_SECRET_ACCESS_KEY" \
    -H "x-amz-security-token: $AWS_SESSION_TOKEN" \
    -H "anthropic-workspace-id: $ANTHROPIC_AWS_WORKSPACE_ID"
```

**Keep the version header.** `anthropic-version` is optional on this endpoint, and `2026-10-21` matches the value in Anthropic's examples.

**Read the right ARN when parsing.** In the sample response for an AWS key, `provider_config` has `type` set to `"aws"` and holds two ARNs. The KMS key is `provider_config.kms_arn`. The other, `role_arn`, is an IAM role such as `arn:aws:iam::111122223333:role/anthropic-cmek`. A `region` such as `"us-east-1"` sits beside them.